**Q: Odd one: our company name doesn't show on the Claude Desktop sign-in screen right away anymore. An admin changed something on Telemetry & updates recently. Related?**

It may be. Check whether **Keep only your organization ID and restrictions on disk** was turned on in the Enterprise Admin Console, under **Organization settings**, on the **Telemetry & updates** page below **Desktop 3P**.

From version 2.7032.0, Claude Desktop saves part of your configuration on the device, normally including the organization's name. With this switch on, the saved copy holds only the organization ID and restrictions. The sign-in screen therefore can't display your organization's name until the app has downloaded the configuration. Releases before 2.7032.0 ignore the switch.